Employees learning Claude end up with workflows running automatically on their behalf, but they get there in stages. Competence with skills and plugins comes before automation, and one completed task using a connector (which gives Claude access to a work tool) comes before that. Training along the way works best with people at the keyboard whenever that is possible, and Anthropic's research-backed AI Fluency principles should inform its design. The opening stage, which takes every user to that first successful connector task, is named Activation.